The secretary of a neighborhood gardening club runs its monthly meetings over video. Her nephew is writing a voting tool for choosing the spring planting, and he needs a way to ask the other members to open it.

The sample poll app in the Zoom plugin's In-Meeting Apps guide, kept in Anthropic's knowledge-work-plugins repository, shows both the setup and the invitation. It configures four capabilities, among them `sendAppInvitation`, and then invites others with that call:

```javascript
import zoomSdk from '@zoom/appssdk';

await zoomSdk.config({
  capabilities: [
    'shareApp',
    'getMeetingContext',
    'getMeetingParticipants',
    'sendAppInvitation'
  ]
});

async function inviteParticipants() {
  await zoomSdk.sendAppInvitation({
    action: 'open',
    message: 'Join the poll!'
  });
}
```

The invitation takes an `action`, set to `'open'`, and a `message` string. The nephew can replace `'Join the poll!'` with wording about the planting vote.